A smart-home assistant on Claude Haiku 5.5 gathers its tool definitions from several device modules, and after a restart they load in a different sequence. The developer is considering saving the original ordering with every conversation so that resumed chats keep Claude's earlier reasoning.

Preserved thinking does not need that. On Haiku 5.5, each `thinking` block is tied to the system prompt, tools and messages that came before it, and the Claude API verifies the match when the block is replayed. Tools are compared as a set keyed by name, so their position in the `tools` array has no effect on the check.

What the developer does need to hold steady is the content. A tool description that gains today's date still counts as an edit, and so does a tool list that grows when a plugin connects mid-session.